Two rules in the Claude for Financial Advisors plugin say that an opening question always names its subject and that a thread is never found by its name. Both follow from how CAIS's assistant labels conversations. The plugin's `ask-caisey.md` reports that a label is drawn from the first question, may be replaced when the thread continues, and is missing when the first answer looked nothing up. An unnamed thread of that kind appears in the advisor's history as "New Chat", just as an empty chat does. The assistant that does this naming is CAISey.